**When to store Claude's response: comparing two designs for an async tool loop**

A loop for async tools on the Claude Messages API sometimes holds a call to `wait`, the declared tool that Claude calls when it has nothing to do until a result arrives. Holding means leaving the call unanswered while a slow tool, already answered with `status: "running"`, finishes. The moment at which the loop appends a response to `messages` decides how much cleanup an early stop needs.

| | Store on arrival | Store once every call has a result |
| --- | --- | --- |
| State during a hold | The wait call is in `messages`, unanswered | The wait call isn't in `messages` |
| After an error in the hold | A `tool_use` block has no result | No call is left unanswered |
| Cleanup for the wait call | Answer it with `A result arrived.` in the message that carries the `failed` result | None |

Anthropic's example Python loop takes the second design. Its `finally` block runs on any stop, a failed request or an error during a wait included. It writes unsent final results to `messages`, stops each running call's work, and closes each such call with a `failed` result.

One placement rule applies to both designs. If no response from Claude comes after the call's last result in `messages`, the `failed` result replaces that result instead of being added as a second one. The second design can meet this case during a hold, because the response with the wait call is missing. When the replaced result is a progress update (a later running result that carries output), copy its output into the `failed` result so that it isn't lost.